**What is a streamed thinking summary actually for?**

*Q: I'm new to the Claude API and keep seeing "thinking summaries" mentioned next to streaming. Why would an app use them?*

They let the people using your app see how Claude arrived at its answer. Claude can reason through a problem before responding, and a summary of that reasoning can be streamed to your client. You display the summary as it comes in, and the answer follows. Take a question about whether a store should apply a 25% discount or a $15 coupon first: the user can read a short comparison of both orders before the final price. Claude may skip thinking on a given request, and on Claude Opus 5.6 and Claude Sonnet 5.6 the summary arrives only after reasoning ends.